**Limits with async tools: same values, longer spans**

Async tools (Claude Managed Agents, beta) change the value of only one limit, the time limit of a call that becomes an MCP Task. What matters more is the span over which limits count. The limits on a script's output and on the results of its calls run over the script's whole life. The limits on a turn keep counting across every message that belongs to the turn.